**Why a mid-run failure can produce different error messages**

Two services built on the Claude Agent SDK can report different errors for the same kind of event. One variable is the language of the SDK in use. The other is whether the CLI had already delivered an error result. Identify both when reading the message your application got after the Claude Code process exited partway through a run in a deployed service.